**What a slash-command workflow should do when something breaks**

Errors in a Claude Code slash-command workflow should be caught early, an approach labelled "fail fast". Once one occurs, the user should get a message explaining what went wrong and clear next steps for recovering. The workflow should also keep its state so that recovery is possible, and it should support rollback so that changes can be undone. These five points are the error handling best practices given by the plugin-dev plugin's command-development skill in advanced-workflows.md.